A knowledge lawyer supports three practice groups, and each has its own drafting rules and client preferences. She needs one system that can follow detailed directions across very long documents without drifting.

Legora uses Claude to power its entire legal platform. Anthropic's guide "Building effective AI agents" reports that Legora achieved 18% higher performance on its proprietary large legal evaluation set, a test collection of complex tasks that belongs to Legora itself. The guide attributes Claude Sonnet's gains to "consistency over large tasks and documents and accurately following complex instructions."

Those two strengths let Legora build flexible agentic workflows that adapt to different practice areas and client requirements, which is the variety she manages. The guide quotes the aim as helping lawyers "review and research with precision, draft smarter, and collaborate seamlessly."